`rbac_group_id` is the only path parameter of Delete RBAC Group Claude Code Managed Settings, an endpoint in the beta Claude Code Managed Settings API for Claude Enterprise organizations. It is a string that holds the ID of the RBAC Group whose Claude Code managed settings are being deleted. Such IDs carry the prefix `rbac_group_`, as in `rbac_group_012rppKaSVsmTo6NqRDXQXNF`. The value fills the last segment of `/v1/organizations/claude_code/managed_settings/rbac_groups/{rbac_group_id}`.